# Reference Card: Keys and Sending Behavior in Claude Desktop

| Where | Input | Result | Release |
|---|---|---|---|
| Command palette | `⌘K` (`Ctrl+K` on Windows and Linux) | Opens the palette, which can archive or delete the current chat, project, task, or coding session | v1.19367.0 (2026-07-07) |
| Cowork preview pane | Tab | Reaches the "Preview page" control | v1.19367.0 |
| Cowork preview pane | Enter | Moves focus into the loaded page | v1.19367.0 |
| Cowork preview pane | `F6` or `Ctrl+F6` | Moves focus back out of the page | v1.19367.0 |
| Web-fetch permission prompt | Enter | Answers "Allow once" | v1.21459.0 (2026-07-14) |
| Cowork composer, mid-response | Send | Queues the message | v1.21459.0 |

**The web-fetch prompt has a default and a separate Enter behavior.** This prompt asks whether Claude may fetch a web page. Version 1.21459.0 changed its default to "Allow all for this website" whenever that grant is available, and kept "Allow once" as the default otherwise. Enter did not follow the default: pressing it always answers "Allow once". A person who wants the site-wide grant therefore has to pick that option some other way than with Enter.

**The Cowork composer lost its Queue button.** The composer is the box where you type messages. In v1.21459.0 it was changed to keep the standard Send button while a response is running. The button appears once you type, and sending at that moment places the message in the queue, so no separate Queue button is shown.